**Letting the MCP tunnel stack create its own certificates**

An engineer who does not want to create certificates for a Claude Enterprise MCP tunnel can leave the job to the stack's setup component. Given an Owner's setup token, it generates a certificate authority (CA) along with a server certificate, and it adds the CA by way of the beta tunnel certificate API. This meets the requirement of the stack's proxy, named `mcp-proxy`, whose server certificate has to come from a CA trusted by the tunnel.